Felix, a freelance web developer, has written a small server that should push outside messages into his coding session, registered it as `webhook` in `.mcp.json`, and now wonders how to launch it for testing. What he built is a Claude Code channel: an MCP server that Claude Code spawns as a subprocess and talks to over stdio. To test it, he starts the session with the development flag and names the server:

```bash
claude --dangerously-load-development-channels server:webhook
```

Claude Code then spawns his `webhook.ts` file. The flag remains necessary if he later publishes the channel as a plugin to his own marketplace, because it isn't on the approved allowlist, which by default holds the channel plugins in `claude-plugins-official`. Channels are in research preview, and Team and Enterprise organizations must explicitly enable them.